**Briefing: The Wealthbox connector for Claude**

**What it is.** Wealthbox is a CRM, or customer relationship management system, built for financial advisors and wealth management firms. The Claude marketplace lists a Wealthbox connector that brings a firm's Wealthbox data directly into Claude. The listing sums up its purpose in one line: "Search, update, and manage Wealthbox data from inside Claude."

**Who it serves.** Three kinds of users are named as the intended audience: financial advisors, enterprise RIA (registered investment adviser) firms and broker-dealers. One condition applies to all three. The connector is built for those already running their client relationships in Wealthbox, since the data it brings into Claude is the data held in that CRM.

**How it is used.** The marketplace listing gives three sample requests that a user can make of Claude through the connector:

1. Prep for a client meeting.
2. Follow up on a deal.
3. Update a record.

For requests like these, the listing says, Claude "works directly against your live CRM data." The third example shows that the connector goes beyond reading. An advisor can ask Claude to change a record as well as look one up, and according to the listing that work is done on the firm's live Wealthbox data.

**Where to find it.** The Wealthbox connector appears in the Claude marketplace with an "Add to Claude" option.